# Briefing: what the Claude Marketplace is and how a purchase is funded

The Claude Marketplace features Claude-powered tools for enterprise customers. The solutions on offer come from Anthropic's own customers, and Anthropic also refers to them as Claude-powered partner solutions.

**How buying works.** The arrangement rests on an Anthropic spend commitment, meaning a commitment that an organization has made to spend with Anthropic. An organization that already holds such a commitment can direct some of it toward solutions in the Claude Marketplace. Two parts of that statement carry conditions. The commitment has to be an existing one, and the wording is "some of" the commitment, so the offer is described as covering a portion of it.

**Why it is set up this way.** Anthropic gives two aims for letting a commitment pay for solutions from its customers. The first is to simplify procurement, the process by which an organization buys what it needs. The second is to consolidate AI spend, so that purchases of Claude-powered tools draw on the commitment the organization already has.

**Where to begin.** The starting point for a buyer is the organization's Anthropic account team. Anthropic's Marketplace page on claude.com puts the invitation as a question and an instruction: "Have an existing Anthropic commitment? Talk to your account team to start using it across Claude-powered solutions from our customers."